# Code review: error handling in a TypeScript tool runner loop

This change uses the tool runner (beta) from the Claude API's TypeScript SDK, which runs tools automatically when Claude calls them. `client` and `myTool` are defined elsewhere. The job should abort when the tool breaks.

```typescript
const runner = client.beta.messages.toolRunner({
  model: "claude-opus-5-6",
  max_tokens: 1024,
  tools: [myTool],
  messages: [{ role: "user", content: "Run my_tool with the query 'hello'." }]
});

try {
  for await (const message of runner) {
    console.log(message.content);
  }
} catch (err) {
  console.error("Tool failed", err);
}
```

**Comment 1: this `catch` won't see exceptions from the tool.** The runner catches them itself. By default it converts each one to a tool result with `is_error: true` and passes it back so Claude can respond. Only the exception's message travels in that result, without the full stack trace.

**Comment 2: inspect the result before it goes out.** Call `runner.generateToolResponse()` on turns that stop with `tool_use`. Confirm that a result exists and that its `content` isn't a string, then scan the blocks:

```typescript
for await (const message of runner) {
  const toolResultMessage =
    message.stop_reason === "tool_use" ? await runner.generateToolResponse() : null;

  if (toolResultMessage && typeof toolResultMessage.content !== "string") {
    for (const block of toolResultMessage.content) {
      if (block.type === "tool_result" && block.is_error) {
        throw new Error(`Tool failed: ${JSON.stringify(block.content)}`);
      }
    }
  }
  console.log(message.content);
}
```

Throwing ends the loop. If Claude should handle the failure, replace the `throw` with a `console.error` call and continue.

**Comment 3: add logging inside `myTool`.** The TypeScript SDK writes no log entry for a failed tool. Only Python does that, with the stack trace, through its `logging` module. Catch the exception in the tool function and log it before returning or rethrowing.